Finance at a wedding-planning marketplace forwards four charges that all mention Claude and asks the lead developer which dashboard controls each one. Four distinct products carry the name, and who bills them helps tell them apart.

- **Claude Platform on AWS** is the Claude API platform billed through AWS Marketplace. It is managed in the Claude Console and the AWS Console.
- **Claude in Amazon Bedrock** is an AWS-native service billed as AWS service usage. It is managed in the Amazon Bedrock console.
- **Claude Enterprise procured through AWS Marketplace** is a claude.ai plan for the chat product, managed at claude.ai.
- **Direct Anthropic accounts** cover the first-party Claude API and claude.ai plans. Anthropic bills them, and they are managed in the Claude Console and at claude.ai.

A Marketplace charge needs a second look, because it could be either the API platform or the Enterprise chat plan.